Salesforce Headless 360 is a Salesforce plugin in the Claude marketplace on claude.com, where it appears under the label "Salesforce - Beta". It is built on the Salesforce MCP Server. According to the listing, the server lets teams securely access Customer 360 data and Salesforce capabilities without leaving the chat. The listing adds that this access takes place while honoring Salesforce security, permissions and governance. The plugin's page offers an "Add to Claude" link.